**Briefing: first use of Airwallex with invoice-chase**

Anthropic's small-business plugin includes invoice-chase, a skill for following up on overdue invoices, and Airwallex is one of the systems it reads invoices from. The skill gives Claude four checks that bear on whether the Airwallex figures can be trusted.

**Which connector is attached.** Two Airwallex connectors exist. The one named airwallex reaches the production account at `mcp.airwallex.com/mcp`, while airwallex-developer offers a sandbox plus docs. The plugin declares the production connector. If the owner attached the developer connector by mistake, every figure is sandbox data, and Claude is instructed to say so and stop.

**Which tools the server offers.** Airwallex's own guidance is to take tool names from the connected server's tool list and not to assume them. On first use, Claude is therefore to confirm that these three exist by name:

```
list_billing_invoices
retrieve_billing_customer
create_payment_link
```

Should the production server name them differently, Claude adapts.

**Whether the account is the owner's.** The tool `get_account_details` can return a legal name that differs from the owner's business even though the account nickname matches. Claude is to confirm the account by its nickname or identifiers before treating it as the wrong one. A mismatched legal name alone is not grounds for stopping the run.

**Whether the unpaid list is clean.** Voiding an Airwallex invoice does not change its `payment_status: UNPAID`. A filter on payment status alone thus pulls in invoices that no customer owes. The skill directs Claude always to pass `status: FINALIZED` too, or else to discard rows whose `status` is `VOIDED`.